**Plugin bundle in the Claude directory: where's the status shown, and what values can it have?**

In the Claude directory developer portal (claude.ai/directory/manage), open the plugin from **Submissions**. The status appears next to the plugin's name, and the card underneath it says what happens next.

A plugin bundle can show any of nine statuses:

- Draft
- Scanning
- Needs changes
- In review
- Approved
- Published
- Not live yet
- Delisted
- Withdrawn

Read the card along with the status, since it carries the details. For an **Approved** plugin, for example, the card names who publishes it. MCP connector submissions have their own, shorter list of statuses.